**Bash refusing commands with doubled backslashes on Windows**

On Windows, Claude Code's Bash began refusing most commands whose backslashes had been doubled by a hook, starting with version 2.1.341 on December 9, 2026. Doubling is risky, since `rm` can end up deleting the wrong files. It's also unnecessary from version 2.1.340 onward. The fix is to find the `PreToolUse` hook that doubles the backslashes and remove it.